**Our cleanup job logs `id` from the response whenever it deletes an external key. A teammate says that's the wrong field, but the value looks right to me. Who's correct?**

Both of you have a point. In the response from the Claude API's Delete External Key endpoint (`DELETE /v1/organizations/external_keys/{external_key_id}`), `id` holds the ID of the deleted External Key, so your logs are accurate. However, `id` is deprecated, and the field to use is `external_key_id`. The two always have the same value, so switching your job over to `external_key_id` changes nothing in what gets logged, and it moves you off the deprecated field.